**Q: Besides a bar referral, does the product-legal setup mention other ways for a small business or an individual to get legal help?**

It does. When someone tells the product-legal plugin's cold-start interview (in Anthropic's anthropics/claude-for-legal GitHub repository) that they are a non-lawyer without regular attorney access, the skill first recommends the professional regulator's referral service and then adds options by type of user. Small businesses are directed to local law school clinics and, in the US, SCORE mentors, which the skill says can point them in the right direction. Individuals are directed to legal aid organizations, which it notes cover many practice areas. The SCORE suggestion is given for the US only.